A bookkeeper in Germany saves her contact list from Excel as a CSV. The headings look correct on screen, yet a colleague's simple script cannot find them.

The tres-import-contacts skill in the TRES Finance plugin for Claude Code handles two causes of this. According to the skill, Excel-saved CSVs include a UTF-8 BOM, or byte-order mark (`\ufeff`), that corrupts the first column header, so it may appear as `\ufeffContact Name` and fail to match. The skill therefore always opens CSVs with `encoding='utf-8-sig'`.

The other cause is the delimiter, the character that separates columns. European Excel exports use `;` instead of `,`. The skill tries commas first, and if comma parsing doesn't find the expected headers, it retries with a semicolon delimiter. Her file can be imported as Excel saved it, provided the expected headers are there.